The beginning-and-end rule, which puts the most important instructions at both edges of the context, is a starting point for prompting Claude rather than the ceiling. With more fluency come more sophisticated ways to structure context: using where in the window information sits, choosing what to include versus cut, and keeping critical instructions from sliding into the dead zone, the middle region where information gets lost. The goal throughout is to make it obvious to Claude what is actually needed.